Security and Legal are the two departments, and API is the account type, that Anthropic's claude.com changelog attaches to its announcement of a feature for logging reads by Anthropic personnel of a customer's retained Messages API or Claude Code content. The changelog entry carrying those labels is titled "Access Transparency is now available," and the feature it describes is Access Transparency.